Before every commit to her chess-commentary side project, Noor deletes the secret string at the top of `main.py`, then pastes it back to keep working on her laptop. Twice she has nearly forgotten.

The Anthropic Python SDK for the Claude API removes that chore, because a client built with no arguments finds its own credentials:

```python
import anthropic

client = anthropic.Anthropic()
```

It resolves them from the environment, using `ANTHROPIC_API_KEY`, or `ANTHROPIC_AUTH_TOKEN`, or a profile created with `ant auth login`. Noor needs one of the three on her machine, and the Python file holds no secret at all. This argument-free form is the preferred one for local development, and API keys should not be hardcoded. Her string at the top of `main.py` can go for good.